One real patient message keeps crashing the parser in a telehealth app. The quickest fix, the engineer thinks, is to paste that message into the coding assistant he uses and ask what's wrong. The company already runs its production Claude calls through Microsoft Foundry under Anthropic's arrangement for health data, and the assistant connects through Foundry too.

He shouldn't paste it. The assistant is Claude Code, and the arrangement is HIPAA readiness, which Anthropic offers for protected health information (PHI). Claude in Microsoft Foundry is an eligible service for HIPAA readiness once its requirements are met, but that coverage doesn't extend to Claude Code through Microsoft Foundry. PHI has to be kept out of those sessions.

To debug the parser in Claude Code, he can write a made-up message with the same structure that holds no patient information. Other HIPAA readiness exclusions are worth checking before PHI is sent anywhere else.